**Four research methods in one skill**

Thematic analysis, affinity mapping, persona development, and opportunity sizing are the methods that Anthropic's Product Management plugin groups together for working with user research. The skill that holds all four is named `user-research-synthesis`. It comes with the plugin, which is designed mainly for Cowork, Anthropic's agentic desktop application, and can be used in Claude Code too.